**Q: We'd rather not roll out a Chrome extension to everyone. Can Claude Cowork still work with websites without one?**

Yes. Claude Cowork has a browser built into the Claude Desktop app, and it doesn't require the Claude in Chrome extension. On Enterprise plans this built-in browser is on by default. You manage it from Organization settings > Capabilities (claude.ai/admin-settings/capabilities), which is a different page from the one for the extension. The two are independent choices: an organization can enable Claude in Chrome, the built-in browser, both, or neither. For your case, you could leave the built-in browser on and turn Claude in Chrome off in Organization settings > Claude in Chrome.